**Finding when directory sync was started or deleted**

When setup of directory sync begins for an organization, the Claude Compliance API logs the event under the type `org_directory_sync_add_initiated`, and the response object is named `OrgDirectorySyncAddInitiated`. Deletion of the sync is logged separately as `org_directory_sync_deleted`, with the object name `OrgDirectorySyncDeleted`. Both records come from the compliance activity feed, where the `activity_types[]` query parameter narrows the results by type. This request returns only the deletions:

```
GET /v1/compliance/activities?activity_types[]=org_directory_sync_deleted
```